A freight-quoting assistant collects carrier bids that arrive long after Claude asks for them. Some bids fail to post, and the developer can't find the matching call anywhere in the outgoing request.

The Claude Messages API's 400 error ``unexpected `tool_use_id` found in `tool_result` blocks`` means that the result isn't a call's first result and that no async call in `messages` has its `tool_use_id`. Search `messages` for a `tool_use` block whose `id` equals that value.

When nothing turns up, two explanations are quick to check. The `tool_use_id` may simply be wrong, perhaps because the carrier's job number was sent in its place; correct it. Or the conversation runs on a message thread, and the thread contains the call. In that case, open the continue request's first message with the late result (the bid sent after the call's earlier result), placing it before any text.